"What actually happens the first time someone taps Ask?" A new hire at a company making a car-maintenance log for iPhone wants to understand how the app gets permission to use Claude when it contains no secret key.

The app uses App Attest, and on first use of Claude on a device it goes through three steps:

1. It requests a challenge from Anthropic.
2. It attests the device with Apple's `DCAppAttestService`.
3. It exchanges the verified attestation for a short-lived access token.

The attestation proves that this installation is a genuine, unmodified build of the app registered in the Claude Console. The token bills Claude API usage to the company's workspace and expires after 1 hour. The new hire won't find these steps in the app's own code, because the Claude for Foundation Models Swift package (beta, requires the OS 27 betas) performs them automatically.